An integration that lets people log in with their Claude account may need revisiting, because endpoints, parameters, and behavior aren't fixed yet and production use might not be appropriate. Two sets of terms apply to this prerelease software: the Service Specific Terms, and the agreement you hold with Anthropic, such as the Commercial Terms of Service. All of this follows from one classification: signing in with Claude is offered as a Beta Service.